Advocates inside each team came from the people who had already done well with AI coding tools. Finding them began with handing out the tools and watching who adopted them early and what those adopters thought worked. Successful projects and individuals were then held up as examples. Andy Fang, co-founder of DoorDash, gave this as his company's method when Boris Cherny, the creator of Claude Code, asked in an Office Hours interview how to make people feel safe experimenting.